**Which bearer token to send on Google Cloud (Anthropic managed)**

An Anthropic API key is not the credential for listing a workspace's rate limits on Google Cloud (Anthropic managed). At `api.anthropic.com`, the Claude API's beta List Workspace Rate Limits endpoint takes `Authorization: Bearer $ANTHROPIC_API_KEY`. At `claude.googleapis.com`, the bearer value comes from Google's command-line tool, using application default credentials:

```bash
-H "Authorization: Bearer $(gcloud auth application-default print-access-token)"
```

The command that supplies the token each time the shell runs this line is `gcloud auth application-default print-access-token`.